**Listing one directory of a Managed Agents memory store**

Suppose a memory store, the beta Claude Managed Agents collection of path-addressed documents, holds both `/notes/todo.md` and `/notes-archive/todo.md`, and you want only the first directory. Filtering on `/notes/` does that, because comparison is by complete path segment and `notes-archive` is a different segment from `notes`. The trailing slash is required. The list parameter that takes this value is `path_prefix`, shown here in Python:

```python
page = client.beta.memory_stores.memories.list(store.id, path_prefix="/notes/")
for item in page.data:
    print(item.path)
```